**Q: How can I narrow Claude's plugin marketplace list to, say, just company-owned ones synced from GitHub? And can I filter for Anthropic's catalog too?**

`GET /v1/organizations/plugin_marketplaces` has two filters. `owner_type` takes `organization` for the organization's marketplaces or `user` for members' personal ones. `source` takes `manual` for marketplaces whose Plugins are uploaded, or `github`, `gitlab` or `public_git` for those synchronized from a Git repository.

```bash
curl "https://api.anthropic.com/v1/organizations/plugin_marketplaces?owner_type=organization&source=github" \
    -H 'anthropic-version: 2026-10-21' \
    -H "Authorization: Bearer $ANTHROPIC_API_KEY"
```

Anthropic's catalog is out of reach here. Its source value is `directory`, and although that value is among the named options for `source`, this endpoint never lists the catalog. Both filters are optional, so either one can be used alone.